Nobody at the veterinary scheduling company can say when the appointment assistant's instructions last changed. Its definition comes from a throwaway Go script that each engineer edits and runs from a personal copy, so there is no history to read and nothing to review.

For Claude Managed Agents, the recommended approach is to describe agents and environments in files, keep those files in version control, and sync them to Claude Platform with the Anthropic CLI:

```bash
ant apply
```

An agent holds the model, system prompt and tools, and an environment holds settings such as cloud networking. With both written as files, a change to the scheduling prompt becomes an ordinary commit.

Creating them in Go, with `client.Beta.Agents.New` and `client.Beta.Environments.New`, remains available for cases where they must be provisioned programmatically. In production that create call belongs in setup, not in the request path.